On call for a media company, Aisha wants to check one line of Claude agent work on Amazon Bedrock straight from her terminal. Her shell holds an AWS access key, a secret key and a session token, and she needs to know how to present them in a curl command.

Anthropic's curl example for Get Session Thread (Amazon Bedrock), the beta Managed Agents endpoint of the Claude API that retrieves one execution thread of a session, authenticates with AWS Signature Version 4. `--aws-sigv4` names the region and `bedrock`, `--user` carries the access key ID and secret access key joined by a colon, and the `x-amz-security-token` header carries the session token:

```bash
curl https://bedrock.$AWS_REGION.amazonaws.com/anthropic/v1/sessions/$SESSION_ID/threads/$THREAD_ID \
    -H 'anthropic-version: 2026-10-21' \
    -H 'anthropic-beta: managed-agents-2026-04-01' \
    --aws-sigv4 "aws:amz:$AWS_REGION:bedrock" \
    --user "$AWS_ACCESS_KEY_ID:$AWS_SECRET_ACCESS_KEY" \
    -H "x-amz-security-token: $AWS_SESSION_TOKEN"
```

Aisha exports the six variables and runs the command.